**Forum thread: "My run is paused and I want to cut its cost"**

**Post.** I use dynamic workflows in Claude Managed Agents (beta), where the agent writes a workflow and a run executes it in phases and threads. My current run is expensive and appears to be paused. I'd like to see the workflow before I change my agent. Should I wait?

**Reply.** The workflow can only be requested after an open run ends, so with a run that will finish soon, waiting is right. Yours is an exception. A paused run isn't worth waiting on, and neither is one whose state is unclear or one that could go on for hours.

You still have three things to read, and none of them takes a paid turn:

- the run's phases, in its `workflow_run.created` event;
- each thread's first input, carried by `agent.thread_message_received` on that thread's own stream;
- for every agent that the workflow defined itself, the system prompt in the `system` field of the thread's `agent`.

**Post.** Is that enough to edit the agent?

**Reply.** It is enough to make a change, provided that you describe it accurately. For a finished run, the sequence for improving cost, speed or quality has three steps. The free material comes first, then the paid turn in which the agent prints the workflow that the run used, and the edit to the agent or client code comes last. You are skipping the middle step out of necessity, so write in your change description that the edit is an inference from the run's events and threads and not from its workflow.